Before relying on a WhatsApp Cloud API setup, a developer can have it reviewed along with its permissions, the design of its webhooks, the way it handles statuses, and whether it is ready for staging. Automations.app covers this review in WhatsApp Business Skills, its plugin in the Claude marketplace, through a skill named `whatsapp-cloud-api-readiness`.